**`fallback_message` and `message` entries**

`"type": "fallback_message"` marks the answering fallback model's entry in this `usage.iterations` example from server-side fallback (Claude API beta), while `"type": "message"` marks the declined first model. `FALLBACK_MODEL_ID` stands for the model that answered.

```json
"iterations": [
  {
    "type": "message",
    "model": "claude-fable-5",
    "input_tokens": 535,
    "output_tokens": 0,
    "cache_read_input_tokens": 0,
    "cache_creation_input_tokens": 0
  },
  {
    "type": "fallback_message",
    "model": "FALLBACK_MODEL_ID",
    "input_tokens": 412,
    "output_tokens": 264,
    "cache_read_input_tokens": 0,
    "cache_creation_input_tokens": 0
  }
]
```

Input counts are kept apart, 535 for `claude-fable-5` and 412 for the fallback model, and both entries carry their own two cache fields.